Diagnosing cache behavior across a multi-turn Claude API conversation in Java takes a marker on the cached block and a diagnostics setting on the requests. `CacheControlEphemeral` is the marker. For the setting, the opening request sends a null previous message id cast to `String`, since an uncast null leaves the call ambiguous. Subsequent requests send `.previousMessageId(previous.id())`. This non-beta feature, cache diagnostics, is configured by handing a `DiagnosticsParam` to `.diagnostics(...)`, starting like this:

```java
.diagnostics(DiagnosticsParam.builder()
    .previousMessageId((String) null)
    .build())
```